What a company has promised publicly about AI is one of the things Claude asks when setting up Anthropic's ai-governance-legal plugin. The questions name voluntary AI commitments the company signed, industry standards it adopted, a principles page aimed at customers, an AI transparency report and public AI principles. Claude also asks about recent history inside the company: did any AI matter go up to the board or the C-suite during the last year? Both lines of questioning belong to Part 4, on governance and escalation, of the plugin's cold-start-interview skill in the claude-for-legal repository.